**Returning my own tool's output to a Bedrock agent session**

*So my app runs a custom tool for a Claude Managed Agents session on Amazon Bedrock. Once it finishes (or blows up), how is the result represented, and how does it get matched to the call?*

The client reports it with a `user.custom_tool_result` event, which belongs to the beta sessions API on Amazon Bedrock. Matching works through `custom_tool_use_id`: it carries the id of the `agent.custom_tool_use` event that the result corresponds to.

The tool's output goes in `content`, an optional array whose blocks can be text, image, document or search result blocks. For failures there is `is_error`, an optional boolean that says whether the tool execution ended in an error.